A university's IT team turned off one model for teaching assistants in Claude Desktop 3P. A graduate student who is both a teaching assistant and a lab member can still pick it.

The Enterprise Admin Console explains this through the way it combines permission policies, its ranked per-group settings. The model list and **Disabled models** count as a single setting. If the lab policy ranks higher and sets either one, the student can get a model that the lower-ranked teaching assistant policy leaves out or turns off.

There are two ways to close the gap. The team can turn the model off in the lab policy as well, or add it to the organization-wide **Disabled models** list, which applies in every case. If the lab policy has its own connection, the team should check that an entry of that list matches the model ID used in that policy.